Fatuma coordinates deliveries for a furniture warehouse. Her dashboard has a bar chart with one series and a line chart with several, and she wants both to show new numbers when she picks a depot, without the charts being created again.

The build-dashboard skill in Anthropic's data plugin (repository anthropics/knowledge-work-plugins) handles both cases with one function, `updateChart(chart, newLabels, newData)`, which edits an existing Chart.js chart. It first sets `chart.data.labels`. Then it checks the first element of `newData`. When `Array.isArray(newData[0])` is true, `newData` is treated as multiple datasets and each inner array goes to the dataset at the same index. Otherwise the whole array becomes the data of dataset 0. Fatuma passes a flat array for the bar chart and an array of arrays for the line chart.

```javascript
chart.data.labels = newLabels;

if (Array.isArray(newData[0])) {
    // Multiple datasets
    newData.forEach((data, i) => {
        chart.data.datasets[i].data = data;
    });
} else {
    chart.data.datasets[0].data = newData;
}
```